Replacing `compaction_control` with server-side compaction (beta `compact-2026-01-12`, edit type `compact_20260112`) may not finish the job when upgrading a tool runner to the `anthropic` Python SDK 1.x. Look next at the code surrounding `client.beta.messages.tool_runner()`. A loop that assembles its own conversation history can lose the compaction blocks, for instance by copying only part of each response. To avoid that pitfall, such a loop appends all of `message.content` to `messages`, with the compaction blocks left in.